**I created a Claude Managed Agents session with a GitHub token on the repo resource, but the API response doesn't show it. Did it get dropped?**

A missing token in the response is normal: `authorization_token` is not echoed in API responses, so you won't see it read back there.

The field is an optional part of a `github_repository` resource in Claude Managed Agents (beta). It holds the GitHub token that is used both to clone the repository and to push to it. Check the spelling for your SDK as well. The field is `authorization_token` in Python, `authorizationToken` in Java and PHP, and `AuthorizationToken` in C# and Go.